**I'd like to push `microsoftAuthBroker` as `required` to our whole Claude Desktop on 3P fleet today. Older installs will just refuse to sign in to the local Microsoft 365 connector until they update, won't they?**

They will do the opposite. Claude Desktop versions earlier than 1.49585.0 read `required` as `disabled` and fall back to browser-only sign-in. Wait until every device that receives the configuration is on 1.49585.0 or later before you set it.

On supported versions, `required` makes sign-in fail when the OS identity broker is unavailable instead of opening the browser, so the refresh token stays held by the broker. Check your operating systems too: Linux has no broker, so `required` is not supported there.